`mcp_servers` is a top-level array on `POST /v1/agents` in Claude Managed Agents (beta, header `anthropic-beta: managed-agents-2026-04-01`). It declares the MCP servers for the agent. In the entry below, `type` is `url`, `name` labels the server and `url` gives its address.

```json
"mcp_servers": [
  { "type": "url", "name": "my-tools", "url": "https://my-mcp-server.example.com/sse" }
]
```

The declaration contains no authentication. Credentials for the server go in a vault, which a session attaches when it is created.